**Why a pinned SHA does not pin every MCP server**

Pinning a plugin marketplace entry to a commit SHA does not fix code that gets resolved from a package registry when a session starts. That happens when an MCP server's `command` is `npx`, `bunx`, `uvx` or `pipx` and the package is named loosely: with a dist-tag like `@latest`, with a version range, or with no version and no local vendored copy. A bare name found under a symlinked `node_modules` is treated as loose too. Such specs are called floating, and detecting them is the job of the static pin check in scan-plugins, a GitHub Action in anthropics/claude-plugins-community.